Results from the Claude Message Batches API can arrive in any order, which means the first item read is not necessarily the answer to the first request submitted. C# code that pairs outputs with inputs should therefore not rely on position. In the Anthropic C# SDK, every item yielded by `ResultsStreaming` names its request through `item.CustomID`, and that value is what to match on.

```csharp
await foreach (var item in client.Messages.Batches.ResultsStreaming(batch.ID))
{
    if (item.CustomID == "req-1")
    {
        Console.WriteLine("Result for req-1");
    }
}
```